`traceparent` is the request header that links Claude API spans to your own OpenTelemetry trace when you call the API without the Anthropic SDK. It carries the trace context of the span that is active in your code. Use it with raw HTTP or with another client, by injecting the active span's context into the request headers.

```python
from opentelemetry.trace.propagation.tracecontext import TraceContextTextMapPropagator

# headers: the dict of headers for the Claude API request
TraceContextTextMapPropagator().inject(headers)
```